Halfway through setting up Enterprise Frontier Safeguards (EFS, in beta) for a city transit trip-planner on Claude Platform, an engineer is handed a note from a colleague: "Bucket is connected, you're done." She isn't sure that connecting it tied it to the trip-planner's workspace.

Connecting and selecting are separate steps. A bucket connected under **Storage destinations** on the Data retention page in the Claude Console becomes a storage destination. It then has to be selected for a workspace, under **Sealed Safety Data storage**, under **Safety Case and Transcript storage**, or under both. The first setting receives prompts, responses and model reasoning encrypted in Anthropic's format. The second receives Transcripts and Safety Cases that the team can read. Her remaining job is to select the destination for the trip-planner workspace, using the same bucket for each setting if the workspace uses both.